Hiro is building a settings page that shows which enterprise options each customer has been granted by Anthropic. His draft prints "off" whenever an option is missing from the response.

The data comes from `programs.efs.features` on the Claude API's beta `BetaUserProfile`, which lists Enterprise Frontier Safeguards features by key:

- `data_retention_exemption`: use of models that normally require data retention, without the data being retained.
- `cmek`: customer-managed encryption keys.
- `storage`: customer-owned storage.

Every feature that the caller's organization may read has a key, whether or not it is approved, so presence alone isn't approval. A missing key does not mean the feature is inactive, which makes Hiro's "off" label wrong. Anthropic may add features, so unrecognized keys should be ignored. He must retrieve the profile with no user-profiles beta header, since lists show `efs` as `null`.